**When to swap an SSH remote for an `https://` URL in Cowork**

Replacing an SSH remote with an `https://` URL is the recommended way to handle certain hosted repositories once Cowork's encryption change takes effect. As of January 4, 2027, a server limited to finite field Diffie-Hellman key exchange or DSA keys might be unreachable for a Cowork task's shell commands. Other servers call for checking and updating the server itself, but the URL swap is the approach for repositories on two services: Azure DevOps and AWS CodeCommit.